**Confirm Claude Mythos access before enabling retention**

A failed Claude API request to Claude Mythos 5, 5.1 or 5.2 can show the same error for two causes. The organization may have no access to the model, or its data retention configuration may not satisfy the model's 30-day retention requirement. Since the error can mean either, the first step is getting the Anthropic account team to verify access, and enabling retention comes afterward. Unlike the 400 that other Covered Models give for unmet retention, the Mythos error is a 404 `not_found_error`.